An unrealistic margin progression in a cash flow projection can come from applying an operating expense percentage to the wrong base. Costs such as sales and marketing (S&M) scale with revenue, so the formula should be `=E29*0.15` where E29 holds revenue. Writing `=E33*0.15`, with E33 holding gross profit, is the error. Anthropic's dcf-model skill, which guides Claude in building discounted cash flow (DCF) models and is published in the anthropics/financial-services repository, lists gross-profit-based operating expenses among the patterns to avoid.